Installing `anthropic` 1.x, the Claude API SDK for Python, calls for Python 3.10 or newer, since 3.10 is the oldest version that the 1.x line supports. A project's Python floor, meaning the lowest interpreter version that it declares, has to be raised first if it sits below 3.10. The floor typically shows up in `requires-python`, `python_requires` or `python-version` settings, and in files such as `tox.ini`, `noxfile.py`, `.python-version` and `Dockerfile`.